**How to go from a customer's message to a shortlist under `search-discovery`**

These steps follow the `search-discovery` skill, which instructs the customer-facing shopping agent in Anthropic's `anthropics/commerce-agents` repository.

1. **Collect the constraints.** Read both the customer's message and the profile the agent was given. From them, take the budget, the recipient, dates, sizes, intended use and dealbreakers.

2. **Apply them without reciting them.** The skill asks that the results themselves show the constraints were honoured. Reading the list back to the customer is not wanted.

3. **Rewrite the request as a query.** Use the terms the catalog uses. The customer's wording is dropped at this stage and does not become the search string.

4. **Show the options.** The shortlist goes in `present_products` and holds three to six options. The recommended one comes first.

5. **Give each pick a `reason`.** A `reason` is a single clause, and it names a constraint of the customer's own that the item meets.

6. **State the trade-off.** If the options differ in a way that matters, say what the difference is in the text of the reply.

7. **Do the arithmetic before any claim about a total.** Add up the prices before saying that several options fit under a figure. If the total exceeds the figure, tell the customer the sum. The skill's wording for what follows is to "offer no chip for a bundle the sum rules out", so a set of items that is over the figure is not put forward as a choice.

Steps 2 and 5 work together. The customer's constraints are not echoed as a preamble, but each pick carries one clause tying it to something the customer asked for.